A customer support manager at a furniture retailer is asked to propose an AI trial. Her first draft says only that the tool will "help agents", and her director sends it back, asking what exactly it will do and what it will cost.

The pilot-to-production guide that Anthropic wrote with Accenture, "Deploying AI from pilot to production", supplies a structure for both answers. It defines the job the AI will do in four parts: the user, the task, the output, and a measurable quality threshold. It also includes a lightweight total cost of ownership model to build before the pilot. Her revised proposal would therefore name who uses the tool, what task it performs, what it produces and what measurable level of quality counts as good enough, with the cost model built before the trial begins.